The conversation table of a drone mapping app allows one result row per `tool_use_id`. That worked until the team wanted Claude to stay responsive while aerial photos are stitched for several minutes.

Async tools on the Claude Messages API fit, but the one-row rule has to go, because an async call gets more than one `tool_result` block. The application replies immediately with a running result, which leaves the call open:

```json
{ "type": "tool_result", "tool_use_id": "toolu_01", "content": "Stitching started.", "status": "running" }
```

When the map is ready, it sends another block for the same call. A block without `status: "running"` is a final result and ends the call:

```json
{ "type": "tool_result", "tool_use_id": "toolu_01", "content": "Map ready: 412 photos stitched." }
```

The request must also declare the wait tool, `{ "type": "wait_20261101", "name": "wait" }`, in `tools`.